When a search turns up no policy on a topic, Claude is supposed to state that plainly and not guess. When a question concerns legal or compliance matters, it should recommend going to HR or legal directly, and every answer should cite the originating document and its section. These three rules are the guardrails written into policy-lookup, the policy-explaining skill in Anthropic's human-resources plugin.